Code that reads a Claude Messages API stream with thinking enabled may need to handle two shapes of response. In one, a thinking block arrives first and the answer text follows it, as in a `claude-opus-5-6` stream with thinking at index 0 and text at index 1. In the other, no thinking block appears. Both are possible when the decision to think belongs to Claude, which is the behavior of adaptive thinking (`"type": "adaptive"` in the `thinking` parameter).